**Provider lists for `web_search` and `web_fetch`**

`web_search` and `web_fetch`, the web tools of self-hosted Claude Managed Agents, become usable only after web tools are turned on, and each works with its own set of inference providers (the `inference.provider` values):

- `web_search`: `anthropic`, `vertex`, `foundry`, and `gateway` using the `anthropic-messages` format.
- `web_fetch`: `anthropic`, `foundry`, and `gateway` using the `anthropic-messages` format.

The lists differ only in `vertex`. Neither list includes `bedrock`.